**Keeping a person out of a Claude Enterprise organization**

Lasting exclusion from a Claude Enterprise organization comes from one of two actions. An administrator can remove the member, or, where single sign-on is required, disable the person's identity provider account. Merely ending the sign-in sessions, trusted devices, and OAuth tokens that the person holds for the organization falls short, since nothing stops an immediate new sign-in. That narrower effect is the job of the Admin API's beta operation for signing a member out everywhere.